**Our frontend and backend are separate GitHub repos. Do I need two Claude Managed Agents sessions, or can one see both?**

One session can mount both. The `resources` array accepts several `github_repository` entries, where each entry describes one repository to mount and has its own `url`, `mount_path` and `authorization_token`. Using the Ruby SDK's beta sessions API with an existing agent and environment:

```ruby
resources = [
  {
    type: "github_repository",
    url: "https://github.com/org/frontend",
    mount_path: "/workspace/frontend",
    authorization_token: "ghp_your_github_token"
  },
  {
    type: "github_repository",
    url: "https://github.com/org/backend",
    mount_path: "/workspace/backend",
    authorization_token: "ghp_your_github_token"
  }
]

session = client.beta.sessions.create(
  agent: agent.id,
  environment_id: environment.id,
  async_tools: {type: "enabled"},
  resources: resources
)
```

The frontend is mounted at `/workspace/frontend` and the backend at `/workspace/backend`. The token field appears on both entries, even though this example uses the same value twice.